`agents/sandbox_tools.py` in the StockPilot workshop repository (anthropics/cwc-workshops, `agent-decomposition/`) contains the inventory agent's 12 legacy tools and is uploaded as `./tools.py` in the sandbox. Three directories hold other materials: `.claude/skills/` has the 5 skill files, 400 lines in total; `evals/` has the 12 tasks, their graders and the CLI; and `data/` has simulated inventory CSVs. The CSVs can be regenerated with this command:

```bash
uv run seed
```